Datasource values in the Glean API identify the app a document comes from, and they are lowercase app names. The API reference of the enterprise-search skill, in Anthropic's claude-tag-plugins repository, lists the common ones: `gdrive` for Google Drive, `slack` for Slack, `confluence` for Atlassian Confluence, `jira` for Atlassian Jira, `github` for GitHub, `gmail` for Gmail, `salesforce` for Salesforce, `notion` for Notion, `linear` for Linear and `asana` for Asana.